A property manager's Claude agent emails tenants about repairs and updates the maintenance database. Its developer wants to run fifty test requests without fifty tenants receiving mail.

This is a case where an eval should stub the tools, replacing them with stand-ins. Real outcomes through the real entry point are preferred, and stubbing is reserved for flows that can't run safely or reproducibly. That covers tools with real-world side effects (sending emails, writing to databases, deleting files) and tools that depend on live external state that has since changed.

He stubs the email and database-write tools, optionally replaying canned tool results such as a saved confirmation. With no downstream effect to inspect, the grader scores the model's tool calls and its response text: whether it called the email tool for the right tenant, and what it said.